**30+ work management tools for Asana in Claude**

A count of "30+ tools" for work management appears in one Claude marketplace listing, which says the tools complement an Asana workspace and sit alongside a team's existing workflows. It also claims that users can coordinate work across teams and link AI insights to real deliverables. The product making these claims on its claude.com page is the Asana connector, which connects Claude to Asana.